**Step 2 of EFS storage on Google Cloud: create and test the bucket**

"Create and test the bucket" is the second step of customer-owned storage setup on Google Cloud Storage for Enterprise Frontier Safeguards (EFS, beta), and its sequence depends on the method you use. In the Claude Console method, you download a Terraform file from the Console, apply it, and test the result. In the Admin API method there are four actions: register the bucket with the API, download the Terraform file from the Claude Console, apply it, and activate the bucket with the API. Both methods take the file from the Console.